A volunteer sports league has Claude Sonnet 5.5 apply tiebreak rules and return the standings through structured outputs, which make the response text schema-matching JSON. Some rankings are wrong, and the organizer's developer wants a cheaper remedy than `xhigh` effort.

One sentence helps. With adaptive thinking in use, she places it at the end of the system prompt:

```text
Think the problem through before you answer.
```

Claude Sonnet 5.5 then thinks before answering more often. The payoff depends on effort, the main control for how much the model thinks. At `high`, accuracy comes near the `xhigh` result, and output tokens rise modestly. At `low` and `medium`, accuracy improves but stays short of what `high` reaches, and the token increase is bigger.

The line does nothing with the `between_tools` thinking type in a request without tools, so adaptive thinking is required.